**Who runs it and who sends the bill?**

A solar installer wants a tool that turns site-survey notes into customer proposals. Its developer plans to use Claude, and the operations manager has two questions before approving anything: which company operates the service, and which company charges for it.

With Claude Models on Google Cloud (Anthropic managed), the two answers are different. Anthropic operates the service, and what the developer calls is the Claude API itself. Google Cloud handles access and billing, and the installer reaches the API through its own Google Cloud project.

The manager should write the full name into the approval request, including the words "Anthropic managed". Google Cloud has two offerings for Claude, and this arrangement describes the Anthropic managed one.